Three questions face anyone assembling material for Claude: what goes in, where it goes, and what stays out. Answering only the first is not enough, since information placed in the middle of a long context tends to be lost by large language models, and each extra item crowds other items toward that middle. Balancing selection against placement and omission is the core tension of context engineering.